**Finding which context management strategies a Claude model supports**

Before relying on the `compact_20260112`, `clear_tool_uses_20250919` or `clear_thinking_20251015` strategy, a developer can check the model's entry in the Claude Models API (`GET /v1/models`). Support is given one strategy at a time, and any of the three entries may be null, so code reading them has to allow for that. Next to them, a boolean named `supported` states whether the model has context management at all. The object holding these values is `capabilities.context_management`.